`zero_fill_days` is a data helper in chartkit, the module supplied by the claude-tag-data-viz graphing skill. It fills the missing days of a timeseries with zero, because, according to the skill, a series with calendar gaps misleads on a continuous axis. The helper should be skipped "when zeros would be the lie", meaning the gaps reflect sparse sampling rather than an absence of events.

```python
import chartkit as ck
ck.zero_fill_days(pairs)
```